To support genomics research at one of Australia's leading biomedical research institutes, Anthropic made an investment in the form of credits for Claude, which the company described as significant. The recipient was the Garvan Institute of Medical Research, whose expertise covers genomics, immunology and cancer. Anthropic made the collaboration with Garvan public in March 2026.